**Requirement and quantity in a nonconformance report**

A nonconformance report (NCR) is the formal record that a part did not meet its requirement. The ncr-writeup skill in Anthropic's Claude for Manufacturing plugin gives Claude rules for two of its fields: which requirement was violated, and how many parts are suspect.

For the requirement, Claude is told to find the drawing, spec or clause and cite four things: the document, the locator inside that document, the characteristic, and the stated value. The revision matters. The citation points to the revision the part was actually built to, even when a later one is now current.

Sometimes no such document can be found. In that case the instruction is to flag the NCR as blocking and say what was searched. Claude is never to assert a requirement it could not locate. The skill describes the citation as "the field the whole chain gates on" and calls a block here a normal, correct outcome. It directs Claude to `reference/requirement-citation.md` for this step.

The suspect quantity is worked out from the work order quantity, the lot and the production window. Claude is to reason explicitly, starting at the suspected mechanism and moving outward, and to state the assumption behind the result. Incomplete traceability makes the scope wider, with the reason given. Narrowing the scope so that the number looks better is forbidden.

A widened figure may still cover only the parts that can be counted. The skill treats such a figure as a floor: Claude sets `qty_suspect_is_minimum` and writes, for example, "at least 660" in every place the number is printed. If the originating record gives no count of parts found, `qty_found` stays null and `qty_found_reason` explains why. No number is filled in.